**Explainer: what a rejected caller is allowed to learn from a federated token exchange**

A caller of `POST /v1/oauth/token`, the endpoint of Workload Identity Federation (WIF) on Claude Platform, presents a JWT from its identity provider (the assertion) and names a federation rule, the configuration that decides which JWTs Anthropic accepts. How much a failure response reveals depends on its status code.

A `400 invalid_request_error` is informative: its message names the problem with the request. A `401 authentication_error` is uninformative on purpose. Whichever check the assertion failed, the message is `Authentication failed`. If the errors varied by check, a caller could change one claim at a time and use the responses to probe how the rule is configured.

Rule IDs get similar protection. A `federation_rule_id` that does not exist, one that is archived, and one that the JWT is not authorized for all produce the same `401`, which prevents enumeration. The fix for that group is to confirm the ID in the Claude Console and check that the rule has not been archived.

The detail withheld from the response goes to the authentication history in the Claude Console, at `https://platform.claude.com/keys/workload-identity?tab=history`, where the entry for an attempt records its deny reason. Two kinds of failure can be absent from that history:

- Requests that returned `400` are never recorded, because Anthropic rejects them before it confirms the rule's organization. Their response message is the place to read.
- A `401` with no matching entry usually means that Anthropic did not recognize the `federation_rule_id`.